**Q: My Claude API webhook code routes everything by `workspace_id`. Will that also work for the events about an external key breaking?**

It won't, because external key event data has no `workspace_id` field. The Claude API's beta webhooks define a pair of types here. `BetaWebhookExternalKeyFailedEventData` (`external_key.failed`) reports an external key that stopped working, and `BetaWebhookExternalKeyRecoveredEventData` (`external_key.recovered`) reports one that works again. Both contain exactly `type`, `external_key_id`, `organization_id` and `id`:

```json
{
  "type": "external_key.failed",
  "external_key_id": "ekey_...",
  "organization_id": "...",
  "id": "..."
}
```

Route these two events by `organization_id` or by `external_key_id`, whose values have the form `ekey_...`. The `id` field is deprecated in favor of the resource-named field.